**How do I make Claude Code show me each edit before it happens? And is there a downside?**

Use the Manual permission mode, in which you approve most edits and commands yourself. During a session, `Shift+Tab` cycles through the permission modes, and Manual is among them. To begin in it from your shell, run:

```bash
claude --permission-mode manual
```

Manual is safe, but it has two costs. Attention fades: after the tenth prompt you start approving without reading. Work also stalls whenever you step away from the keyboard, because Claude is waiting for your answer. Interactive terminal and VS Code sessions start in auto mode, so Manual is something you switch to when you'd rather see an edit or command first.